`contact-operations` is the part of the ActiveCampaign plugin for Claude that manages contacts, lists, tags, segments and custom fields. The Claude marketplace listing for the plugin says to use it when the user wants to organize contacts, perform bulk operations, clean up data, or understand segmentation strategy.